**Q: When Claude runs a script with Programmatic Tool Calling, where do I see what it printed?**

Look for the Code Execution Result content block in the Claude API response. Programmatic Tool Calling (PTC) lets Claude write code that calls your tools inside the code execution environment. In the Claude Cookbook's PTC example, published November 24, 2025 and run on claude-sonnet-4-6, the script's output came back in that block, which showed two things: a status, "Success (exit 0)", and the script's stdout. The stdout in that run began like this:

```
Found 8 engineering team members

Employees who exceeded $5,000 standard budget: 3
```

The status tells you how the run ended, and stdout holds the text that the script printed.